**Interactive UI and zero-touch OAuth for Claude plugins**

For interactive UI inside chat, a Claude plugin developer can turn to the MCP extension called MCP Apps. For zero-touch OAuth for enterprise users, the extension is Enterprise Managed Auth. Anthropic named these two on September 25, 2026 as ways to improve the experience of using a plugin, and it added at the time that further MCP features and extensions would be supported soon.